Licensed professionals dealing with a state licensing-board matter have a Claude marketplace plugin aimed at their situation. It takes the form of a read-only MCP server with an educational purpose, so Claude can draw general information from it but does not get legal advice through it. The plugin is called BoardWise, and the marketplace page sums it up in one line: "Calm board-defense guidance for licensed pros."